**Q: My cached skill listing is still within its TTL. Can my MCP host skip verifying the skill's files?**

No, freshness is not integrity. According to SEP-2640, the MCP Skills Extension proposal created on 2026-04-23, the `skills/list` result carries two list-caching attributes in MCP protocol versions 2026-07-28 and later: `ttlMs` and `cacheScope`. They are defined as for `tools/list` and `resources/list` in SEP-2549 and have the same semantics. `ttlMs` is a freshness hint for the listing, and `cacheScope` is a cache-scope marker.

Neither is an integrity property. The extension's integrity and verification rules govern skill content regardless of how fresh a cached listing is. SEP-2640 is a Final proposal kept as a historical record, and the current MCP specification is authoritative for anything changed since.